**Every repository brings its own add-ons**

A consultancy's engineers open dozens of client repositories in Claude Code, and many arrive with their own skills, agents, hooks and MCP servers. Aisha, who manages the laptops, has been asking staff to delete these by hand before starting work.

The setting `strictPluginOnlyCustomization` replaces that routine. It blocks skills, agents, hooks and MCP servers that come from user and project sources. The value `true` locks all four:

```json
{
  "strictPluginOnlyCustomization": true
}
```

If Aisha wants to lock only some of them, she can supply an array that names which ones. She should warn her engineers that the block covers user sources as well as project sources, so their personal additions are affected too.

The key is managed-only. Claude Code reads it from a managed source, the settings an organization deploys, and it has no effect in user or project settings files.